Ten minutes before an onboarding session, a training coordinator tells Hannah, the IT administrator, that the new sales cohort is in the company directory but not yet in Claude. Hannah wants to pull the latest directory state herself instead of waiting.

Claude Enterprise organizations with SCIM provisioning, the Enterprise plan feature that syncs members and groups from an identity provider, can run a manual sync on demand from two places in the admin settings. The first is Organization settings > Groups, where Hannah clicks "Check for updates" under SCIM sync. The second is Organization settings > Organization and access, where she scrolls to the User provisioning section and clicks "Sync." Either way, she then selects whether to sync members, groups, or both. She should allow roughly one minute per 100 members in the organization for the manual sync to run.